**Reference: tool names in the Opus Growth plugin**

Opus Growth, a Claude marketplace plugin for managing advertising through chat, lists its tools by name. Many of them pair a platform with an action. Five groups appear with a full create, edit and read set:

```
ai_server_create         ai_server_edit         ai_server_read
apple_ads_create         apple_ads_edit         apple_ads_read
business_profile_create  business_profile_edit  business_profile_read
chatgpt_ads_create       chatgpt_ads_edit       chatgpt_ads_read
google_ads_create        google_ads_edit        google_ads_read
```

The list also includes `google_analytics_create`, `google_analytics_read`, `linkedin_ads_create` and `linkedin_ads_edit`. Five further tools fall outside that naming pattern: `account_snapshot`, `fetch`, `ga4_link_google_ads`, `get_connection_status` and `get_report`.

The `ai_server` prefix matches AI Server, the plugin's website hosting. There the connector can create a site, deploy and edit files, handle DNS verification and mail records, set 301 redirects, and back up or restore the database. Each of those changes comes back as a preview and is applied only with `confirm=true`, once the user has approved it.

For answering questions, the listing names the user's own data in sixteen services. Nine are ad platforms: Google Ads, Meta Ads (Facebook and Instagram), Microsoft Advertising (Bing Ads), TikTok Ads, LinkedIn Ads, ChatGPT Ads, Apple Ads, Snapchat Ads and Reddit Ads. The other seven are Google Analytics 4 (GA4), Google Search Console, Google Tag Manager, Google Business Profile, Google Merchant Center, YouTube and WordPress.